**Decision rule, please: managed, own sandbox, or local execution for programmatic tool calling with Claude?**

Programmatic tool calling lets Claude invoke your tools from code it writes. Start with Anthropic-managed execution if your platform and model are supported (for example Claude Opus 5.5 on the Claude API or Claude Platform on AWS, with the code execution tool at `code_execution_20260120` or later) and you have no need to operate your own execution environment.

When the managed offering doesn't fit, two questions decide it. If security is critical, choose self-managed sandboxed execution, where the code runs in your own restricted container. If your application can safely run arbitrary code and you want the smallest implementation, choose client-side direct execution, where your app runs the code locally without a sandbox.